A support team lead approves sensitive browser actions before Claude performs them. One afternoon the approval prompt names the help centre's address while the browser is showing a different tab, and she asks her developer why.

With the beta browser toolset (`browser_toolset_20260801`) in the Anthropic Python SDK, the `confirm` callback that asks for approval is shown the tab URL from the driver's last report, not from the browser itself. That report is what the driver's `_browser_state(context)` method returns, so a careless report misleads the approver.

The developer's driver must mark exactly one tab `active`, truthfully, and honor `tab_id` in every member tool that takes one. After `new_tab`, the new tab must be the only active one, or the call fails. Even with an accurate report, the page may have moved since, and an approved call runs wherever the tab is by then.